**What a result-less `server_tool_use` or `mcp_tool_use` block means**

`server_tool_use` and `mcp_tool_use` blocks record server tool calls in a Claude API conversation. When such a block has no result block, the tool is still waiting to run. A follow-up request that prevents the run fails with `was found without a corresponding ... block`, and the end of that message is informative. An ending of ``but no `<name>` tool was provided`` or `is not available after the last message` says the request no longer defines the tool. `<name>` is replaced by the tool's name, such as `web_search`.